The owner of a coffee subscription business has her numbers spread across several separate platforms, and she hesitates over every budget decision because no single view shows the whole company. Triple Whale, an ecommerce company whose agents run on Claude, describes exactly this problem. According to Triple Whale, brands struggle with data fragmented across multiple platforms, which keeps them from truly understanding the entire business and therefore from deciding with confidence. Anthony DelPizzo, Triple Whale's Director of Product Marketing, says in Anthropic's case study that the company began from that same experience: "Our founders faced these challenges running a brand firsthand, and, since our origin, believed AI would be the unlock to solving them." Her difficulty is the one Triple Whale says it was founded to address.